A small studio builds a text adventure game on the Claude API. Its prompt cache has stopped being read, and the developer is about to write a logging layer that saves every large request body for comparison.

Cache diagnostics can replace that work on platforms that offer it. It compares consecutive requests on the server side, so no payload logging is needed. It is opt-in: every request has to include a `diagnostics` object. The first request of the session sets `previous_message_id` to null:

```json
"diagnostics": {"previous_message_id": null}
```

Each request after that sets `previous_message_id` to the `id` of the previous response. The object belongs on the opening request too, because a later comparison typically cannot be made against a request that left it out. On later turns, the response's `diagnostics.cache_miss_reason.type` names where the two requests diverged.